**`URL is unset or invalid` for a Claude Code plugin's MCP server**

`URL is unset or invalid` appears after the server name in the Claude Code message `Invalid MCP server config for "<server>": <error>`, shown in the `/plugin` **Errors** tab for an MCP server that a plugin bundles. It means the server's URL uses a `${user_config.*}` option that isn't set. Set the option from inside a Claude Code session:

```text
/plugin configure <plugin>
```